A developer building a real estate valuation app has a tool that takes a long time to pull comparable sales. She wants Claude to draft the rest of the report in the meantime, but her code uses the SDK tool runner, and every run stalls on that lookup.

The Messages API has a feature for this goal, called async tools, which lets Claude keep working while a slow tool runs. The obstacle is the helper she chose. The tool runner, a beta SDK helper that runs tools when Claude calls them and manages the request/response cycle, doesn't support async tools. Under the runner, Claude waits for each tool's result.

To get the overlap she wants, she has to stop using the runner for this workflow and write the tool loop herself, handling tool calls, tool results and conversation state in her own code.